An adult who is blocked from signing in to the Claude mobile app as under 18 may suspect that the app store has the wrong age on record. Asking Anthropic for a correction will not resolve it, since Anthropic cannot change app store account information. The age is managed through the person's Google account or Apple Account, and the party to contact is the appropriate support team for the device.